**When to use local scope for an MCP server**

Local scope, one of Claude Code's three installation scopes for Model Context Protocol (MCP) servers, keeps a server private to you and limited to the project where you added it. It suits three cases: personal development servers, experimental configurations, and servers with credentials you don't want in version control. The entry lives in `~/.claude.json` instead of the project's shared `.mcp.json` file.